# Questions and answers on Glean calls in the enterprise-search skill

These answers follow the Glean API reference of the enterprise-search skill in anthropics/claude-tag-plugins.

**Why does a fetched document have no text?**
Real Glean omits content from `/rest/api/v1/getdocuments` unless the request asks for it. Setting `includeFields` to `["DOCUMENT_CONTENT"]` requests the full text. Glean-compatible backends may include content every time.

**How does `/getdocuments` report a document that cannot be returned?**
The response's `documents` object is keyed by the id or url that was requested. Normally the value under a key is the Document object directly. When the document is missing or not visible to the caller, the value is an error entry, and its `error` is a plain string:

```json
{"error": "Document not found"}
```

**Why do search previews contain highlight markers?**
Each entry in a result's `snippets` is a match-centered preview shaped `{"text": "...", "snippet": "..."}`. The `snippet` field is deprecated and may contain highlight markers, so `text` is the one to read.

**How do facet filters combine?**
Entries in `requestOptions.facetFilters` are AND'd. Only the `values` inside a single FacetFilter are OR'd, so alternatives belong together in one filter. Each value looks like `{"value": "...", "relationType": "EQUALS"}`, and the other relation types are `ID_EQUALS`, `LT`, `GT` and `NOT_EQUALS`.

**Why is there no `cursor` in a search response?**
The opaque `cursor` is absent on the last page, and `hasMoreResults` states whether another page exists. On earlier pages the token is passed back verbatim. The request for page 1 omits it.